**Stopping a repeated restricted-model notice in Claude Code**

A notice that a model is restricted by the organization's settings keeps returning while some configuration still names that model. Check the `model` frontmatter of subagents, skills, and commands, the `model` field in settings files, `ANTHROPIC_MODEL`, and `--model`, then delete or change the value. A user who needs the blocked model should ask the organization admin to enable it. For a permitted replacement, run `/model`, whose picker leaves restricted models out.